The evaluation harness in Anthropic's mcp-builder skill, `scripts/evaluation.py`, tests a locally run MCP server over the stdio transport and launches that server itself. The `-c` flag names the command that runs the server, `-a` supplies the command's arguments, and the last item is the evaluation file:

```bash
python scripts/evaluation.py \
  -t stdio \
  -c python \
  -a my_mcp_server.py \
  evaluation.xml
```

Environment variables are added in `KEY=VALUE` form with `-e`, which is repeated for each variable, as in `-e DEBUG=true`.